**`default_config` and `permission_policy` edits under `ant apply`**

Keys nested inside a field, such as a toolset's `default_config` or its `permission_policy`, must be spelled out in full to be changed or reset with the Anthropic CLI's `ant apply`, even when the target is the default. Avoid deleting the key or writing `{}`. After a deletion, the command can report no change and keep the old value, and some other update to that Managed Agents resource can silently reset it outside the plan. `metadata` keys differ: deleting one removes it.

```yaml
tools:
  - type: agent_toolset_20260401
    default_config: {permission_policy: {type: auto}}
```